Picture a conversation that pauses over lunch and resumes with a follow-up question. In a self-hosted Claude Managed Agents (beta) environment, the session is still open when that user message arrives, even if its worker finished with it long ago. Some worker, whether the earlier one or another, claims the session and downloads the attached memory stores once more. The original worker let go because the session stayed idle for the worker's idle limit.